**When the browser blocks audio in a Zoom Video SDK web app**

A browser may refuse to play audio automatically in an app built on the Zoom Video SDK for Web. The remedy shown in the Zoom plugin's event-handling guide is to put a button on screen so that the user can turn audio on with a click. The guide counts this case among its must-handle audio events, and the app detects the block by listening for `auto-play-audio-failed`.

```javascript
client.on('auto-play-audio-failed', () => {
  showAudioEnableButton();
});
```